**What is an ExternalKey object in the Claude API, and who owns it?**

*New to this. I assumed each workspace has its own external key settings that I can edit whenever I like. Is that right?*

Not quite. An `ExternalKey` object in the Claude API is a CMEK external key config, and it belongs to the caller's organization. Its scope is the organization, and workspaces attach to it rather than owning it.

Editing is also limited. As soon as any workspace references a config, the provider fields of that config become effectively immutable. The reason is decryption: data that has already been encrypted still needs that config in order to be decrypted. The `display_name` remains editable through the Update External Key endpoint, `POST /v1/organizations/external_keys/{external_key_id}`, which returns the `ExternalKey` object.